`roles/claude.admin` is the role needed to set up API tracing on Claude Models on Google Cloud (Anthropic managed), where tracing became available on December 15, 2026. Someone holding this role adds an OpenTelemetry destination, either in the Claude Console or through the Admin API. The API then exports spans for the organization's requests to that destination.